A camping gear brand drafts launch announcements with the Claude API. Last month's draft called a tent "the lightest in its class", a line found in no brief. When the developer told Claude to delete unsupported claims, editors could no longer see what had been cut.

One prompt can restrict the inputs, verify afterward and leave visible markers. This version, written for a cybersecurity product, adapts directly to a tent:

```text
Draft a press release for our new cybersecurity product, AcmeSecurity Pro, using only information from these product briefs and market reports.
<documents>
{{DOCUMENTS}}
</documents>

After drafting, review each claim in your press release. For each claim, find a direct quote from the documents that supports it. If you can't find a supporting quote for a claim, remove that claim from the press release and mark where it was removed with empty [] brackets.
```

Each empty [] shows editors where an unsupported claim was removed. The two safeguards reduce hallucinations without eliminating them, so key specifications still get checked.